**`session-report` and `receipts` compared**

`session-report` and `receipts` are two plugins that read the same Claude Code transcripts but answer different questions. `session-report` answers "where am I wasting tokens": it looks at cache hit rates and expensive prompts and hands over a list of optimizations, so it is installed to make usage cheaper. `receipts` answers "was this worth it": it shows what shipped, in which projects and against what spend, so it is installed to explain why the usage was worth paying for.